**I found `inference_geo: "us"` in our Claude API request settings. Does that change what we pay?**

It does. On Claude 4.6 and later models, `inference_geo: "us"` requests US-only inference and multiplies token prices by 1.1x. Every token category is affected: input tokens, output tokens, cache writes and cache reads. Global routing, `inference_geo: "global"`, is the default and uses standard pricing.

With Claude Opus 5.6, for instance, standard prices of $4 input and $20 output per million tokens become $4.40 and $22.

Claude Haiku 5.5 charges higher prices when a prompt is over 100,000 tokens. The 1.1x multiplier applies to those higher prices too.